**Reading a 403 from inside the sandbox**

A genealogy app has an agent merge family-tree files attached to each session. The merging works, but one helper script fails with a 403 when it calls a place-name lookup service over HTTPS. The developer first suspects a bad API key.

The app's cloud environment (its sandbox definition) in Claude Managed Agents (beta, header `managed-agents-2026-04-01`) sets `limited` networking and no other fields, so no hosts are allowed. Files, memory stores and GitHub repositories attached to the session remain available, which explains why merging succeeds. When a sandbox request on port 80 or 443 is refused because its host is not allowed, the response is a 403 that names the blocked host. If the 403 names the lookup service that way, the remedy is to allow it in the Python SDK `config`:

```python
"networking": {"type": "limited", "allowed_hosts": ["places.example.com"]},
```